# Decision guide: wait, change the request, or fix something else

When a write through the Plugins API (Claude Enterprise organizations only) fails, `error.details.error_code` often shows which of three responses fits.

**Wait, then retry** on `scan_pending` (409). The version's `content_scan` reads `processing`, and the request can be tried again when the scan finishes.

**Pick a different version** on `scan_failed` (400). The scan blocks this version, so it cannot be served to members.

**Fix the encryption key** on `cmek_key_disabled` or `cmek_key_network_blocked` (both 400). Your organization's customer-managed encryption key is unavailable. Until it is restored, creates, version creates, served-version changes, and archive downloads return these codes.

**Check ownership first** on `plugin_name_taken` (409), where the marketplace already holds the name:

```json
{
  "type": "error",
  "error": {
    "type": "invalid_request_error",
    "message": "...",
    "details": {
      "error_code": "plugin_name_taken",
      "plugin_id": "plugin_01Hq3vX8kZcN2mB7pR4tY9wL"
    }
  },
  "request_id": "req_018EeWyXxfu5pfWkrYcMdjWG"
}
```

Someone else might have made the plugin named in `details.plugin_id`. Fetch it with `GET /v1/organizations/plugins/plugin_01Hq3vX8kZcN2mB7pR4tY9wL` and read `created_by`. A plugin created by an API key shows an `api_actor` carrying that key's `apikey_` ID, the same actor that the Compliance API Activity Feed attaches to the key's writes. A value of `null` means that no creator is recorded. Then choose:

- If it is the plugin you meant to update, upload to `POST /v1/organizations/plugins/{plugin_id}/versions`.
- If it is a different plugin, upload yours under another name.
- If the error has no `plugin_id`, also upload under another name.